Should every button wiggle, or should the animation go somewhere specific? A photographer commissioning a portfolio site from Claude is unsure. Anthropic's `<frontend_aesthetics>` prompt, from its November 12, 2025 article "Improving frontend design through Skills," tells Claude to concentrate on high-impact moments:

```
- Motion: Use animations for effects and micro-interactions. Prioritize CSS-only solutions for HTML. Use Motion library for React when available. Focus on high-impact moments: one well-orchestrated page load with staggered reveals (animation-delay) creates more delight than scattered micro-interactions.
```

The tool depends on the stack. A plain HTML portfolio should rely on CSS-only solutions first, while a React build should use the Motion library when it is available. According to the prompt, a single well-orchestrated page load, in which elements appear in sequence through `animation-delay`, delights more than small effects scattered around the page. That points the photographer toward a staggered reveal on load.